**When to declare the wait tool**

The wait tool, which lets Claude wait for an async tool result in the Claude API, goes into `tools` on the first request of a conversation. Keep it on every later request that sends `tools`:

```json
{ "type": "wait_20261101", "name": "wait", "max_wait_seconds": 600 }
```

The entry is mandatory when `messages` contain a running result (a `tool_result` with `status` set to `"running"`) or a late result (one sent afterward for an earlier call). That requirement remains after every call has ended. Adding the entry partway through changes `tools`, which affects prompt caching and preserved thinking. Async tools need a model that supports them.